**The per-request failure count and its bias**

A per-request failure count tallies each Claude API request that fails the preserved-thinking check, the match between a replayed `thinking` block's `signature` and the conversation before it. The figure overstates the damage. On models with the check, such as Claude Mythos 5.2 and Sonnet 5.5+, one edit to an earlier turn invalidates every thinking block after it, and the same stale block then fails anew on each later request that includes it.